A single setting named "algorithm", set to `ES384`, drives all login signatures in a furniture-rental service: those it creates to prove its identity and those it verifies on tokens from Claude.

The setting has to be split, because signing in with Claude (beta) publishes two separate lists in its discovery document.

`token_endpoint_auth_signing_alg_values_supported` covers authenticating to the token endpoint: `ES256`, `ES384`, `ES512`, `ML-DSA-44`, `ML-DSA-65`, `ML-DSA-87`, `PS256`, `PS384`, `PS512`, `RS256`, `RS384`, and `RS512`. The rental service can keep `ES384` here.

`id_token_signing_alg_values_supported` covers ID tokens, which identify the person: `ES256` and `RS256` only. Each app uses one, ES256 unless it is switched to RS256 in the Claude Console. The verifier should accept only the algorithm that the app is set to, except during a switch.